**Q: A user attached 25 documents to one message, and suddenly the Messages API wrote our whole conversation to the prompt cache again. Nothing earlier was edited. How come?**

The API looks for cached text only among the last 20 content blocks of a request. Each document is one block, and Claude's previous reply and the user's new question also count toward the 20. With 25 documents in one message, the text cached on the previous turn is too far back to be found, so the API caches everything again.

This can happen whenever one request adds 20 or more blocks. To fix it, also add `cache_control` to Claude's previous reply, or to the user's previous message if that reply has 20 or more blocks by itself.